**Q: Why did Claude Code want approval to publish an artifact while I was in plan mode? The same thing happened when my scheduled task fired.**

Both are cases where Claude Code checks before the first publish of each artifact, the live page it puts on claude.ai. The first case is a session in plan mode. The second is a publish during a turn that began because a session-scoped scheduled task fired in your session, instead of because you typed a prompt. These checks apply outside `bypassPermissions` mode. In auto mode, the classifier reviews the publish in place of asking you. Cloud scheduled tasks are a separate matter with their own conditions for publishing without asking.